**My billing spreadsheet hardcodes prompt cache reads at a tenth of the input price for every Claude model. Still accurate?**

No. The cache read rate depends on the model, so a single constant will overstate costs for several of them. As a share of base input price, the tiers are:

- 2.5% on Claude Fable 5.2, Claude Mythos 5.2, Claude Fable 5.1 and Claude Mythos 5.1
- 5% on Claude Opus 5.6, Claude Opus 5.5, Claude Sonnet 5.6 and Claude Sonnet 5.5
- 10% on other models

On Claude Fable 5.1, for instance, base input is $10 per million tokens and a cache read is $0.25 per million. Your formula would show $1, four times the real price. Store the percentage per model.